**Bringing an in-house certificate authority to a Claude tunnel**

An organization issuing certificates from its own PKI for MCP Tunnels, a private beta feature that links Claude to private MCP servers, starts with key strength: RSA from 2048 bits or ECDSA from P-256, signed with SHA-256 or better. The upload holds exactly one PEM certificate, no bigger than 8 KB and currently valid. Three extension checks follow: `keyCertSign` appears in KeyUsage, SubjectKeyIdentifier is present, and BasicConstraints says `CA:TRUE` with the critical flag. A certificate meeting all of this qualifies as the tunnel's CA certificate.